Priya, an IT administrator at a logistics firm, wants Claude to stay out of files beyond the project folders on the build servers that her developers reach over SSH. On one Linux server, a shell command that Claude ran still listed files from another directory.

The setting for this goal is `blockReadsOutsideWorkingDirectories` in Claude Desktop's managed configuration. In an SSH remote session, Claude Code runs on the host and the key is evaluated there. To hide files from shell commands, it needs Claude Code's sandbox dependencies installed on that host.

Where those dependencies are missing, or where the host runs Windows, the key still confines Claude's file tools. Shell commands can read outside the working directories on such hosts, and only some commands need approval. Priya's fix on the Linux server is to install the sandbox dependencies.